**Two sandbox settings that are no longer combined across managed sources**

When several managed settings sources in Claude Code set `sandbox.ripgrep` or `sandbox.credentials.awsPairs`, their values are no longer combined as of version 2.1.257. The highest managed source that sets one of these keys supplies its entire value. This describes what happens under the merge option, written as `managedSourcesBehavior: "merge"`.